The `ant` CLI worker does not mount memory stores on self-hosted Claude Managed Agents environments. A memory store (public beta) is a workspace-scoped collection of small text documents that persists across sessions. On a `self_hosted` environment, downloading and syncing stores is the job of the SDK worker, `EnvironmentWorker`, which exists in Python, TypeScript and Go. It places each attached store at `/mnt/memory/<store-name>/` and reconciles the copy with the store on an interval.